**Our admin is about to switch us to Chat and Cowork unified. What happens to the Claude Science tasks I already have in Cowork? I'm halfway through one analysis.**

After your organization moves to **Chat and Cowork unified**, Claude Science (beta) shifts out of Cowork tasks and into chats. Your earlier tasks remain available to open, so you can still look back at them. Continuing one works differently, though: you start a new chat and add that task's files to it. For your half-finished analysis, bring its files into a fresh chat and carry on from there. The unified setup also lets you use Claude Science on web, desktop, and mobile rather than only in the Mac or Windows desktop app.